**To keep transcripts tidy, my agent framework cleans up old messages before each call to Claude Fable 5.1. Could that cause trouble?**

It can. When a harness (the code that runs your agent loop) edits earlier turns between requests to Claude Fable 5.1, those edits invalidate the thinking blocks that came after the changed content. If you see requests failing with the following text, look at this behavior first:

```text
bound to a different conversation
```

The remedy is an append-only conversation history: add new messages at the end and leave everything already in `messages` unchanged. Send each assistant turn back exactly as the Claude API returned it. Deleting an earlier entry counts as an edit, just as rewriting one does, so tidy-up steps that remove old messages are included.